**`Up` right after `Ctrl+C` in Claude Code**

The `Up` key restores a draft that you have just cleared in Claude Code. When nothing is running, a first press of `Ctrl+C` clears the prompt input. Pressing `Up` once right afterward, while the prompt is still empty, brings the cleared draft back. This immediate recovery requires Claude Code v2.1.288 or later.